**Q: Our advisor has always returned readable text in testing. Can we just assume text when parsing those Managed Agents events?**

Don't assume it. In Claude Managed Agents (beta, `managed-agents-2026-04-01`), an Anthropic policy determines whether the output of an advisor model, the stronger model your agent consults mid-turn, is readable. That policy can change without any API change, so a consumer that gets text today could later get `[{"type": "redacted"}]` placeholder blocks. Treat `text` and `redacted` content blocks as equally normal in anything that consumes these events. Check each block's type, show the advice when it is text, and render a marker when it is redacted rather than crashing. A marker can be as simple as this:

```
[redacted advice: content withheld by the advisor model's policy]
```

The advisor thread's own `agent.message` events need the same handling, since they become placeholders too.